External audiences and the public may receive aggregate, privacy-preserving insights from Anthropic on how its AI systems are used, shared to advance Anthropic's mission. To guard against an individual's specific usage patterns being identified, every insight has to reflect a meaningful diversity of users and inputs. That requirement comes from the aggregation thresholds implemented in Clio, the system Anthropic uses to analyze usage in aggregate.